**`@anthropic-ai/claude-agent-sdk/extract` and `extractFromBunfs`**

`@anthropic-ai/claude-agent-sdk/extract` is an export that version 0.3.144 of the Claude Agent SDK for TypeScript added for applications built with `bun build --compile`. Its function `extractFromBunfs(binPath)` copies the platform native binary out of the compiled executable's virtual filesystem. Import the binary with `with { type: 'file' }`, call the function, and pass the result to `options.pathToClaudeCodeExecutable`. The first import path below is a placeholder.

```ts
import binPath from '<platform native binary>' with { type: 'file' };
import { extractFromBunfs } from '@anthropic-ai/claude-agent-sdk/extract';

const options = { pathToClaudeCodeExecutable: extractFromBunfs(binPath) };
```